A pharmacy chain's stock-query assistant gets its saved configuration edited by a release job, and this morning the job stopped with HTTP 409. Nothing about the API key had changed.

In Claude Managed Agents (beta, header `anthropic-beta: managed-agents-2026-04-01`), an agent is a saved configuration, and UpdateAgent (`POST /v1/agents/{agent_id}`) edits it. A 409 from that call reports a mismatch on the `version` value that the request carried. The job sends `"version": 4`, and supplying any `version` of 1 or higher switches on optimistic concurrency, which accepts the write only when the number matches.

The developer can inspect the agent with `GET /v1/agents/{agent_id}` and `GET /v1/agents/{agent_id}/versions`, then resend with a matching number. Because `version` is optional, dropping it also removes the check, but the update then becomes unconditional and the last write wins.